**Q: Total beginner here. I have never sent a request to Claude through Vertex AI. Where does the Claude Academy course start, and will it assume I'm already set up?**

The Claude Academy course "Claude with Google Cloud's Vertex AI" opens with a module called "Accessing Claude with the API", and setup is one of its lessons. It begins with accessing the API, then Vertex AI setup, then making a request. From there it moves on to multi-turn conversations, system prompts, temperature and response streaming. The final two lessons deal with controlling model output and structured data. A quiz on accessing Claude with the API ends the module.